Sofia's video consultation tool worked on her laptop. After she deployed the Next.js app to a subfolder of her design agency's domain, the call that fetches the join token began returning an HTML page instead of JSON.

The Zoom plugin's `ui-toolkit/web` skill, which covers the Zoom Video SDK UI Toolkit, lists this symptom: when an API returns HTML instead of JSON, check the basePath in the fetch URL. The basePath is the subpath under which the Next.js app is deployed.

For such a deployment, the skill sets both `basePath` and `assetPrefix` to that path in `next.config.ts`:

```typescript
// next.config.ts
const nextConfig = {
  basePath: "/your-app-path",
  assetPrefix: "/your-app-path",
};
```

API routes are then fetched with the full path, prefix included:

```typescript
fetch('/your-app-path/api/token', { ... })
```

Sofia replaces `/your-app-path` with her own subfolder in all three places.